Speeding trends, utilization trends and plain-language answers to fleet questions are all offered by one plugin in the Claude marketplace on claude.com. Its listing puts it this way: "Surface speeding and utilization trends, answer fleet questions in plain language, and turn insight into action as part of your AI workflow." The wording comes from the page for MyGeotab MCP, which brings MyGeotab fleet data into Claude.